A founder built a guitar-practice coach on her own account, storing every student's conversation so that lessons resume where they stopped. A music school has now bought the app and plans to continue those saved conversations through the school's separate account.

The saved histories include `thinking` blocks from Claude Haiku 5.5, and those blocks work only in the account that produced them or in an account linked to it. Through an unrelated account, they don't work.

Each stored conversation should be replayed through the account that produced it. For the handover, the developer records the originating account with every conversation and routes requests accordingly: older lessons go through the founder's account, new lessons through the school's.

The restriction matters only to applications that store conversations and replay them through a different account.